Lucía has a dozen MCP servers set up across Cursor and Claude Desktop. To debug one of them, she opens a client's settings in one window and starts copying commands and arguments into the MCP Inspector field by field, making a typo in the second path.

The Inspector can import those definitions for her. On the Servers screen, **Add Servers** brings in MCP servers that are already configured elsewhere, so nothing has to be retyped. It parses the client configs of Claude Desktop, Cursor, Cline and VS Code directly, which covers both of Lucía's clients.

Add Servers accepts a second kind of input too: a server's own MCP Registry `server.json`. When Lucía later wants to try a server that she has never configured in any client, she can import it from that `server.json`. Imported servers merge into the active catalog, the Inspector's writable server list.